# Design note: a session status badge

**Context.** Our desktop host runs Claude Code sessions through the TypeScript Agent SDK and needs one badge showing whether a session is busy, waiting for a prompt or blocked on us.

**Input.** The badge reads `SDKSessionStateChangedMessage` (`type: "system"`, `subtype: "session_state_changed"`). These messages are opt-in, so the host sets the environment variable `CLAUDE_CODE_EMIT_SESSION_STATE_EVENTS=1`.

**Mapping.** The `state` field takes one of three values:

```typescript
const labels = {
  running: "Working",
  idle: "Ready for a prompt",
  requires_action: "Needs your answer",
};

if (message.type === "system" && message.subtype === "session_state_changed") {
  badge = labels[message.state];
}
```

`running` means the session is working. `idle` means Claude Code is waiting for the next prompt. `requires_action` means the session sent our host a request, such as a permission prompt, and cannot proceed until it gets an answer.

**Decision 1: assign, don't toggle.** Claude Code can report the same state more than once. The handler therefore stores the latest value. Any one-time effect, such as a sound, compares the new state against the stored one first.

**Decision 2: keep `idle` and `result` independent.** A turn's `idle` message may come before or after its `result` message. The badge follows the state message, the answer pane follows `result`, and neither assumes the other has already arrived.

**Open question.** Sessions sometimes leave a background subagent or a workflow run going. Whether `idle` waits for that kind of background work is controlled by `CLAUDE_CODE_BG_TASKS_REPORT_RUNNING`, and we need to choose the behavior we want before release.